**Estimating run time for a due diligence batch on the Claude API**

*600 lengthy contracts, processed one after another. Roughly how long, and can I shorten it?*

Plan for as much as a minute per document: Claude might need up to a minute to generate a summary of a long document with a large number of tokens. If all 600 took that long, a sequential run would last about ten hours.

Sending API calls to Claude in parallel lets a large collection finish in a reasonable timeframe, since several summaries are generated at once. Parallelism has a ceiling, though. Check Anthropic's rate limits to determine the maximum number of API calls that you can perform in parallel, and keep your concurrency within that number.